**Q: What is "US Data Zone Standard", and why did it come up when I asked about running Claude inference in the US on Foundry?**

US Data Zone Standard is a deployment type available to Claude in Microsoft Foundry deployments that are hosted on Azure, and it keeps inference within the United States. It came up because Foundry handles inference location differently from the first-party Claude API. On the Claude API, you would send the `inference_geo` parameter with the value `"us"` on a Messages API request. On Claude in Microsoft Foundry, that parameter is not applicable, so the choice is made through the deployment type instead of in each request. Note the condition: the option is for deployments hosted on Azure, so confirm how yours is hosted.